The smallest valid tool definition that a Model Context Protocol (MCP) server can publish under the 2026-07-28 schema needs only a string `name` and an `inputSchema` describing the parameters. Everything else may be omitted: the human-readable `title` and `description` strings, an `icons` array of `Icon` objects, an `outputSchema` for structured output, `annotations` of type `ToolAnnotations`, and `_meta` of type `MetaObject`. This shape, with two mandatory fields and six optional ones, is the `Tool` interface.